Even on the newest Claude SDK release, a tool call from a failed structured-output response on Claude Opus 5.6 or Claude Sonnet 5.6 can still execute through the tool runner (beta). An unfinished `tool_use` call runs when code invokes `generate_tool_call_response()` / `generateToolResponse()` on it, or adds the turn with `pushMessages()` or `setMessagesParams()`, so confirm that `stop_reason` is `tool_use` first. A finished call can also fire ahead of the stop, before the outcome is known, when the eager option is on: `run_tools_eagerly` / `runToolsEagerly`.